Arm 3 tests the repaired harness in the three-arm protocol, the A/B/C eval for Claude API preserved-thinking migrations. Preserved thinking, on models such as Claude Mythos 5.1 and Claude Haiku 5.5, requires that content sent before a `thinking` block remain unchanged when it is replayed. Once the migration's fixes to history edits are in place, the eval runs again on the same frozen inputs. `drop_block`, the behavior that discards invalidated blocks instead of failing the request, stays set exactly as it was for the unfixed harness in Arm 2.